**Worked example: a month of Claude cost by model, cost type, and token type**

A finance analyst wants to know how September 2026 spend divides across models and kinds of charge. The cost endpoint of the beta Usage and Cost Analytics API answers this in one Python SDK call:

```python
client = anthropic.Anthropic()

rows = client.beta.organization.analytics.cost.list(
    starting_at="2026-09-01T00:00:00Z",
    ending_at="2026-10-01T00:00:00Z",
    group_by=["model", "cost_type", "token_type"],
)

for row in rows:
    print(
        f"{row.group.model} {row.group.cost_type} {row.group.token_type}: {row.cost.amount}"
    )
```

Grouping by `cost_type` produces a row for every cost type, and `token_type` divides token cost into a row for every token type. Both dimensions exist only on the cost endpoint. Neither uses up a slot in the five-dimension `group_by[]` limit, and `limit` does not apply to them, so a page can contain more rows than `limit`.

Each model yields eight rows: five `tokens` rows, one per token type, and one row apiece for `web_search`, `code_execution`, and `session_usage`.

Take the `claude-opus-5` row with `cost_type` of `"tokens"` and `token_type` of `"cache_read_input_tokens"`. Its `cost` object reads:

```json
{
  "currency": "USD",
  "amount": "41280.000000",
  "list_amount": "51600.000000",
  "requests": null
}
```

Both amounts are strings in cents, written to six decimal places. The cost after discounts and before credits is $412.80, the list-price cost is $516.00, and the difference is $103.20. The `null` in `requests` is expected, since grouping by either `cost_type` or `token_type` makes that field `null` on every row.